If a newly installed copy of Claude Desktop on an agency device connects to claude.ai, that is the default behavior, and it continues until the device is told where Claude for Government lives. IT administrators redirect the app by supplying one value per device, known as the bootstrap address. Where the device is managed and receives that value through a configuration profile, the same profile also removes the claude.ai sign-in choice from view.